**To see Claude Code usage per person, do I have to configure OpenTelemetry on each developer's laptop? We already route everyone through Claude apps gateway.**

No. Claude apps gateway gives you per-developer usage metrics with no per-machine OTEL (OpenTelemetry) configuration. Claude Code emits OTLP metrics, logs, and opt-in traces. In sessions signed in through `/login`, the CLI stamps each export with identity attributes authenticated by your identity provider: `user.id`, `user.email`, and `user.groups`. Those attributes let usage roll up per developer.

Client telemetry is off by default, so you still have to enable it centrally by setting `telemetry.forward_to` together with `listen.public_url` in the gateway's configuration.